Priya manages an operations team and hasn't written Python in years. She has signed up for a session on building hosted AI agents and worries that she will spend it typing code and fixing typos.

She won't have to type code. The "Ship Your First Managed Agent" workshop, in the GitHub repository anthropics/cwc-workshops, teaches Claude Managed Agents with Claude Code doing the writing. Its project file for Claude Code, `ship-your-first-managed-agent/CLAUDE.md`, says that the person it works with is there to learn Claude Managed Agents and sets the division of labour: "You write everything; they paste one prompt per part and then talk to the agent you built."

Priya's job is therefore to paste one prompt for each of the four parts and then chat with the agent that results. The repository labels the workshop a sample that is not maintained and not accepting contributions.